A missing key is the sign of success when you withdraw a customer's zero data retention (ZDR) eligibility mark with the Claude API's Python SDK: `efs_edc_20261119` disappears from the returned attestations. Before running the code, stop sending the customer's requests with ZDR, since this beta call won't do so. Skip the removal for anyone who also has Enterprise Frontier Safeguards through your company.

```python
client = anthropic.Anthropic()

profile = client.beta.user_profiles.update(
    "uprof_...",  # the end customer's user profile ID
    policy_attestations={"efs_edc_20261119": None},
    betas=["platform-efs-attestation-2026-11-05"],
)

print(profile.policy_attestations)
```

The method doing the work is `client.beta.user_profiles.update`.